**Skill re-injection after compaction in Claude Code**

Compaction in Claude Code treats skills differently from other instructions. A skill is a folder of instructions, scripts and resources in `.claude/skills/`, and its full body enters context only when it is invoked. When the conversation is compacted, Claude Code re-injects the skills that were invoked, but only up to one total budget shared across all of them. If many skills were invoked during the session, the oldest ones are dropped first. Anthropic described this behavior in its June 18, 2026 article "Steering Claude Code."